**Q: Imports broke after going from 0.x to v1 of the Anthropic Python SDK: `BetaBase64PDFBlockParam`, `Transport`, `READ_MAX_BYTES`. New names?**

Version 1 removed those deprecated aliases and exports. The replacements are:

- `anthropic.types.beta.BetaBase64PDFBlockParam` becomes `anthropic.types.beta.BetaRequestDocumentBlockParam`.
- `anthropic.Transport` becomes `httpx2.BaseTransport`.
- `anthropic.ProxiesTypes` becomes `httpx2.Proxy`.
- `anthropic._types.AsyncTransport` becomes `httpx2.AsyncBaseTransport`.
- `anthropic.lib.tools.agent_toolset.READ_MAX_BYTES` becomes `anthropic.lib.tools.agent_toolset.DEFAULT_MAX_FILE_BYTES`.

The transport and proxy types now come from `httpx2`, the API-compatible fork of `httpx` on which v1 is built. Running a type checker such as `pyright` or `mypy` after the upgrade helps you find leftover uses of the old names.